A graduate student uses Claude for coursework and is thinking about asking it about rent and card debt too. First she wants to know whether those money chats would be used to train future AI models.

The answer depends on where the conversation happens. Personal Finance in Claude, the feature Anthropic announced on November 5, 2026 for asking about connected bank and card accounts, has its own hub. Anthropic says that conversations with Claude in the Personal Finance hub aren't used to train its models. For anything she shares with Claude outside the hub, her privacy settings apply. A question about rent asked in the hub falls under the first rule, while the same details typed into a chat elsewhere fall under her settings. Anthropic's Privacy Center has more details.